# Comparison: Six plugin-dev Skills to Study as Templates

Authors of Claude Code plugin skills are advised by the skill-development skill, one of seven in Anthropic's plugin-dev toolkit, to study the other six as templates. Each is recommended for a different strength.

| Skill | What it demonstrates |
|---|---|
| hook-development | Progressive disclosure, utilities |
| agent-development | AI-assisted creation, references |
| mcp-integration | Comprehensive references |
| plugin-settings | Real-world examples |
| command-development | Clear critical concepts |
| plugin-structure | Good organization |

Several of these strengths correspond to locations in the scheme called progressive disclosure, which assigns each kind of content its own place within a skill directory.

| Location | Content |
|---|---|
| `SKILL.md` | Core concepts |
| `references/` | Detailed docs |
| `examples/` | Working code |
| `scripts/` | Utilities |

The hook-development skill fills all four places. It has a 1,651-word `SKILL.md`, three files in `references/`, three working hooks in `examples/` and three utilities in `scripts/`.

Placing files in the right folder is insufficient on its own, because the scheme also requires `SKILL.md` to reference these resources. According to skill-development, Claude doesn't know the resources exist if `SKILL.md` makes no mention of `references/` or `examples/`. Its fix is a part of `SKILL.md` headed "Additional Resources" that gives each reference file and example by path with a brief description, so that Claude knows where to find additional information. One such entry looks like this:

```markdown
### Examples
- **`examples/script.sh`** - Working example
```